The person who watches the budget at a small toy company asks why Claude keeps pausing over a still image when the video is what matters. The QuickDesign skill, in the anthropics/claude-plugins-community repository, answers with its own cost figures.

A banana edit, the Nano Banana image edit that becomes a video's reference, costs about 12-48 credits and takes 30-60 seconds. A Seedance reference-to-video (R2V) render costs about 400-600 credits and takes 3-5 minutes. A wrong edit caught at the image stage therefore wastes roughly 12-48 credits, while the skill says a wrong edit that goes through Seedance costs 50× more. For that reason Claude shows the edit and waits for approval before rendering, and the skill calls the 30-second pause cheap insurance.